**After skipping a response I rebuild my last `user` message from scratch with just the new result. Too aggressive?**

It can be. With async tools on the Claude Messages API, leaving a response out of `messages` means that an async call's new result goes in your last `user` message. Change only that call's block. The other blocks stay, including a wait call's answer, which says how that wait ended.

Suppose that the message holds only job 12's first running result (`status: "running"`), Claude's response is empty, and the job then finishes. The final result replaces that block and keeps the job ID:

```json
{
  "role": "user",
  "content": [
    { "type": "tool_result", "tool_use_id": "toolu_01", "content": "Job 12: 227 passed, 1 failed: test_login" }
  ]
}
```

If your requests send `thread`, check that field's limits before changing an earlier message.